**My token estimator uses a single words-per-token ratio for every Claude model. Good enough?**

One ratio will be off for some models, because Claude models don't all share a tokenizer, the component that splits text into tokens. On models before Claude Opus 4.7, a group that includes Claude Opus 4.6, 1M tokens holds about 750k words. The current tokenizer arrived with Claude Opus 4.7, and on it 1M tokens is roughly 555k words, or 2.5M Unicode characters. A 600k-word manuscript collection would therefore fit within 1M tokens by the older estimate and exceed it by the newer one. Another rule of thumb puts 200k tokens at roughly 150k words. All of these numbers are approximations, so key your estimator to the model.